**No text came back, so there is nothing parsed to read**

Code that uses a parsed structured outputs result immediately can meet `None` (Python) or `null` (TypeScript) instead of data. With the Claude SDK helpers, this occurs when a model later than Claude 5.5 stops with `schema_enforcement_failed` and the response's `content` lacks any `text` block. Looking at the stop reason first avoids the surprise. The value that comes back empty is `parsed_output`.